**Decision Guide: Responding to Rising Claude Code Spend on Google Cloud**

Because Claude on Google Cloud has consumption-based pricing, a Claude Code bill depends on token volume and on the models used. The right response depends on the cause. The guidance below follows an Anthropic article of October 27, 2026.

**A few sessions are very expensive.** An arbitrary cap is not the recommended answer. Anthropic argues for guiding developers over restricting them, since high-cost Claude Code sessions are often high value and generally come from power users.

**Routine work runs on a model it does not need.** Anthropic says waste tends to sit in the long middle of heavy spenders, and its example is using Fable for a daily routine that Sonnet can easily handle. Each model has its own price per token, so fitting the model to the task is a major control. Anthropic reported that setting a model default works really well: most people stay with it, and those who switch usually have a reason.

**Some groups should have only certain models.** The Claude apps gateway, a self-hosted service between Claude Code and Claude on Google Cloud, takes a model allowlist per identity provider (IdP) group and enforces it server-side on every request. Defaults can accompany allowlists or replace them.

**Spend continues with nobody watching.** Look for a forgotten scheduled task that still runs automatically, which is Anthropic's other example of waste.

**A fixed fee is preferred.** Google Cloud offers provisioned throughput, which provides reserved capacity for a fixed fee instead of pay-as-you-go. Separately, Claude models on Google Cloud have quotas: per-minute limits on requests, input tokens and output tokens, set for each model family and endpoint location.